**EndConversation when every other tool is denied (Claude Code)**

EndConversation, the session-ending tool in Claude Code, can be removed by deny rules in one case. The rules must remove every other tool and also match `EndConversation`, as `"*"` does. Claude Code then removes it too rather than leaving it as the only tool, unless an allow rule names `EndConversation` explicitly. A deny list that removes every other tool without matching `EndConversation` leaves it in place.